Flutter Video Sessions and React Native Video Sessions are the two use cases for custom mobile video sessions in `zoom-general`, the cross-product reference skill of the partner-built Zoom plugin in Anthropic's knowledge-work-plugins repository. Flutter apps are mapped to `zoom-video-sdk-flutter` plus `zoom-oauth`. React Native apps are mapped to `zoom-video-sdk-react-native` plus `zoom-oauth`, so only the Video SDK skill differs between them.